**Quick one: can the Default Workspace be the EFS half of a traffic split?**

No. Enterprise Frontier Safeguards (EFS), in beta on Claude Platform, is unavailable in the Default Workspace, so the EFS side of the split has to be some other workspace.

Splitting by workspace is the right method, though. Once EFS is on in a workspace, it covers every request sent there, to every model. To apply it to only part of your traffic, keep two sets of workspaces: turn EFS on for one set in the Claude Console, leave it off for the other, and send each workload to the matching side. Decide on this layout before setup begins, because some of the setup choices can't be undone.